**Skills in the Claude apps**

In the Claude apps, skills are enabled under Settings > Capabilities > Skills, after a user browses the skills directory to find them. Skills are repeatable workflows taught to Claude, and the directory is Anthropic's collection of partner-built ones. There is a prerequisite, stated in Anthropic's December 18, 2025 announcement: skills require Code Execution and File Creation to be enabled.